**Claude API message thread hit a refusal. Same thread for the rephrased message, or a fresh one?**

A fresh one. Once a response in a message thread comes back with `stop_reason: "refusal"`, the conversation should carry on in another thread. If you use the SDK's thread helper, it starts that thread for you. If you manage threads yourself, add the step to your refusal handling.

One case falls outside this rule: a declined summary. That happens when safeguards refuse the compaction call that writes a summary. It also reports `refusal` as the stop reason, but message threads treat it as an exception. No summary comes back in that case, so keep the original messages.